**PATCH SPEC and PATCH REVIEW BRIEF compared: two patch files in Claude Security's `ci-review` skill**

Two of the four named paths in the `ci-review` skill of the Claude Security plugin have "patch" in their names, and they are easy to confuse. The `ci-review` skill is the scan run by the plugin's GitHub Action, and its file is `plugins/claude-security/skills/ci-review/SKILL.md` in anthropics/claude-plugins-official.

*What they share.* Both belong to the same set of names, alongside SCRIPTS and REPORT SPEC. Every path in that set lies under `${CLAUDE_PLUGIN_ROOT}`, is substituted at invocation, and is to be used verbatim. The two patch files also live in the same folder, `skills/claude-security/specs/`.

*Where they differ.* PATCH SPEC is labelled "the patch products contract", and its file name is `patch-spec.md`. PATCH REVIEW BRIEF is labelled "what a patch's researcher is asked", and its file name is `patch-review-brief.md`. The skill writes them as links:

```markdown
- [PATCH SPEC (the patch products contract)](${CLAUDE_PLUGIN_ROOT}/skills/claude-security/specs/patch-spec.md)
- [PATCH REVIEW BRIEF (what a patch's researcher is asked)](${CLAUDE_PLUGIN_ROOT}/skills/claude-security/specs/patch-review-brief.md)
```

*A neighbour of another kind.* After these links comes the skill's last line, which points at a file that is not one of the four named paths:

```markdown
@${CLAUDE_PLUGIN_ROOT}/skills/claude-security/role.md
```

This is an @-reference rather than a labelled link. Its target, `role.md`, belongs to the same `claude-security` skill as the two patch files, but it sits one level up, directly in that skill's folder instead of in `specs`.